A verification lead at a chip company keeps a running list of questions about AI coding tools. She wants to hear what actually works, what does not, and what is coming, and she wants it from people at the company that builds the tool. Her schedule leaves no room for a session at a fixed time.

Anthropic's webinar "Claude Code for Semiconductor Teams: Live AMA with Anthropic's Applied AI Team" fits this need, because it is available on demand. It is run as an open AMA, an ask-me-anything session, about what is working, what is not, and where Claude's capabilities are heading. The speakers are Eric Burns (Applied AI), Mahima Rupakula (Applied AI, Hardware Design) and Jeff Garcia (GTM), all from Anthropic. She can find it at https://claude.com/resources/webinars/claude-code-for-semiconductor-teams.